**Do blocked MCP and custom tool calls show up anywhere?**

*I assumed only built-in tool events record permission decisions in Claude Managed Agents. My PHP audit script reads just `agent.tool_use`. Am I missing denials?*

Probably. Tool calls that the server denied or paused are visible on three event types: `agent.tool_use`, `agent.mcp_tool_use` and `agent.custom_tool_use`. Your script should read all three.

The field is `evaluated_permission`, but its spelling follows the SDK language. PHP and Java use `evaluatedPermission`, while C# and Go use `EvaluatedPermission`.

One more gap to close: if the session is a multiagent session, list each thread's events as well as the session's. Managed Agents is in beta.